Where safety data is kept can decide how a platform sets up a customer. If the customer needs that data to sit in a cloud account belonging to them, the platform, meaning the business that serves them with Claude, has a reason to let them hold the storage. Enterprise Frontier Safeguards (EFS) covers this case with the customer's own bucket and key. A separate reason for the same setup is a customer's need to be able to revoke their key.